Retrieve API Key, the Admin API endpoint at `GET /v1/organizations/api_keys/{api_key_id}`, is intended for programmatic key management: code that looks up information about an API key in your Anthropic organization by its ID. It requires an Admin API key and does not return the key's secret. Anyone who simply wants to view or create their own API keys should go to the API keys page in the Claude Console rather than call this endpoint.